**Letting a Bedrock agent spawn other agents**

Between 1 and 20 agents can be listed for a coordinating Managed Agents agent on Amazon Bedrock to spawn as session threads. Three entry forms exist: `{"type":"self"}` permits recursive self-invocation, `{"type":"agent","id","version"}` is a versioned reference, and a plain string gives an agent ID. In the Anthropic Terraform provider this is the optional `agents` list under `coordinator`, the attribute that the `multiagent` block of `anthropic_beta_bedrock_agent` requires.

```terraform
multiagent = {
  coordinator = {
    agents = [{ self = {} }]
  }
}
```